**Production runtime overlay in modernize-assess**

The production runtime overlay is Step 4, an optional step, of the modernize-assess command in the code-modernization plugin for Claude Code. It applies when telemetry exists, whether as an APM (application performance monitoring) MCP server, batch logs, or runtime exports the user can supply. Claude is told to gather p50, p95 and p99 percentile figures for the key jobs or routes, tag each functional domain with its wall-clock cost and p99/p50 variance, and add a small Runtime Profile table. Without telemetry, the assessment records that fact and Claude continues with the next step.